A pub quiz generator builds ten rounds from a single sports almanac PDF, making one call per round with the identical document. The developer wants better performance on those repeat calls and isn't sure where in the request the setting belongs.

Prompt caching on the Claude Messages API improves performance on repeated queries about the same PDF. It is switched on with `cache_control`, which sits in the `document` block beside `source`, at the same level rather than inside it. In the Python SDK, with `pdf_data` holding the base64-encoded almanac:

```python
message = client.messages.create(
    model="claude-opus-5-6",
    max_tokens=1024,
    messages=[{
        "role": "user",
        "content": [
            {
                "type": "document",
                "source": {"type": "base64", "media_type": "application/pdf", "data": pdf_data},
                "cache_control": {"type": "ephemeral"},
            },
            {"type": "text", "text": "Write five quiz questions about tennis."},
        ],
    }],
)
```

Here `client` is `anthropic.Anthropic()`. Each round changes the question in the text block.